**Questions and Answers: Workout Feedback From Hevy in Claude**

*What is Hevy?*
It is a gym workout tracker for mobile devices. Users record exercises, sets, reps and weights in the app, put together workout routines, and track how they progress over time.

*Can Claude comment on past training?*
Yes. With Hevy in Claude, a user can have Claude analyse their workout history and respond with personalised feedback.

*How might someone ask for that feedback?*
Hevy's Claude marketplace listing offers this wording as an example: "Based on my past 20 workouts on Hevy, what tips can you give me to improve?" The question points Claude to a specific stretch of history, the past 20 workouts, and asks for tips on improving.

*Which of the plugin's tools have names beginning with get?*
There are four. They are `get_user_preferences`, `get_user_workouts`, `get_user_routines` and `get_hevy_routine_folders`. Their names refer to preferences, workouts, routines and routine folders respectively.

*Does the plugin include a search tool?*
It includes one, called `search_hevy_exercises`.

*How do those tool names relate to the app's own features?*
Workouts, routines and exercises are all things the Hevy app deals with: people log exercises during gym workouts and build routines. The same three subjects appear in the names `get_user_workouts`, `get_user_routines` and `search_hevy_exercises`.